**Decision guide: should you request Claude Duet?**

Claude Duet is a research preview of Claude that takes requests by text or voice message and carries them out in your connected apps. Four questions help you decide whether to sign up.

*Does your work resemble what it handles?* Typical requests include "Clear out anything in my inbox that I don't need to read," "Check Stripe for unpaid invoices and draft reminder emails for me to approve," and "Pull together a brief on this company before my 2 pm meeting." If you have chores like these to hand off, it fits.

*Would a plugin help?* Claude Duet supports plugins, including the small business plugin, and it can suggest ones that fit your work.

*Are you eligible?* Three conditions must all hold: a Pro, Max, or Ultra plan; a Claude account in the US, India, Indonesia, Brazil, or Japan; and an invitation from the waitlist or from a Claude Duet user. Enterprise plans are excluded for now, and Anthropic plans to add them later.

*Do you need it by a fixed date?* Access opens in waves, so the waitlist can't guarantee when you'll get in. Features can also change while the research preview lasts.

If the answers point toward signing up, visit claude.com/product/claude-duet and select "Join the waitlist." The form asks for your name, your email address, your Claude plan, and whether your phone is an iPhone or an Android device. Existing Claude users should give the email on their Claude account. After you select "Submit," watch for an email saying it's your turn.